**Specification note: the "provider" field in a deployment form for Claude Opus 5.6 and Claude Sonnet 5.6**

An internal deployment form lets engineers pick a cloud and a model. A dropdown with only "Microsoft", "Google" and "Bedrock" hides distinctions that decide which Claude features are available. The form follows these rules.

**Microsoft Foundry needs a hosting sub-field.** When the model is Claude Sonnet 5.6, offer both Hosted on Anthropic and Hosted on Azure. When the model is Claude Opus 5.6, show Hosted on Anthropic alone and reject the Azure option, since Opus 5.6 does not have it.

**Google Cloud needs two entries.** Label the first "Vertex AI", with the help text "Claude Models on Google Cloud (Google managed)", which is what Anthropic's docs call Claude on Vertex AI. Label the second "Claude Models on Google Cloud (Anthropic managed)". Do not copy the Vertex AI feature list into the second entry: the Anthropic managed offering is distinct, and its availability is documented on its own.

**Amazon Bedrock needs an endpoint reminder.** Opus 5.6 and Sonnet 5.6 have one Bedrock endpoint, `bedrock-runtime`, unless the docs add Mantle. On either selection, the form asks the engineer to confirm that the calling code was compared with the list of features this endpoint lacks. The same check applies to Claude Fable 5.2 and Claude Mythos 5.2, which Bedrock also serves on `bedrock-runtime` only.